# Questions admins ask when adding Claude Tag credentials

Claude Tag connectors let Claude act in a tool from Slack with a credential of its own. Admins with the **Owner** role or the **Claude Tag Admin** permission manage them in **Organization settings > Claude Tag**.

**Is pasting an API key the only way to authenticate?**
Some services, Amplitude among them, support a sign-in as well as a key. For those, the **Add a connector** dialog presents **How Claude authenticates**, with **Paste an API key** already selected. Choosing **Sign in to Amplitude as Claude** leads to a form with a **Sign in with Amplitude** button.

**Whose account should sign in?**
An account made for Claude. Anyone in a channel where the connector applies can use it through Claude, so a personal login is the wrong choice.

**How can I tell where a new credential is active?**
The connector's page has an **Access from** table, with a status line beneath each new credential's name. It says **On for all of Slack.** for a credential that applies everywhere. It says **Not assigned yet. Choose where Claude can use it.** for one that is waiting on your selections under **Assign access**.

**Can a credential cover less than all of Slack?**
There are three routes. Connecting from a workspace's or channel's own page confines it to that place from the beginning. Adding it from the **Claude's connectors** tab and then restricting it on its page suits a set of channels. Adding it to a new bundle keeps it off everywhere until you choose where it applies.